**Should you hold back attribution while customers have open conversations?**

No. Start sending the ID even though a customer's in-progress Claude API conversations will be affected. Those conversations began with no ID, so the first attributed request is a change from none to one. Their previous thinking blocks can be dropped and can go uncounted in token counting, and a request to continue a message thread gets a `404`, after which the SDK thread helper replays it in a new thread. This is the expected result of introducing a `passthrough` user profile ID.